**Several tags in one `projects.tags.update` call**

`client.beta.organization.apps.projects.tags.update` in the Python SDK accepts a claude.ai project ID and a map of project tags, labels that classify Claude Enterprise spend, and sets or changes them together. Tags absent from the map keep their values. Should the API refuse even one entry, the project is left exactly as it was. The method belongs to the beta Admin API, and the SDK sends the `ce-project-tags-2026-10-09` header for you.

```python
import anthropic

client = anthropic.Anthropic()

client.beta.organization.apps.projects.tags.update(
    "claude_proj_01KGp4eZNug9ri4kE35RSppq",
    tags={"cost_code": "CC-4410", "team": "research"},
)
```